**I want `acme-corp/plugins` to be the only marketplace allowed in Claude Code, and I want it already set up for everyone. Can one file do both?**

Yes. Set both keys in `managed-settings.json`: `strictKnownMarketplaces` restricts what users can add, and `extraKnownMarketplaces` registers the marketplace for them.

```json
{
  "strictKnownMarketplaces": [
    { "source": "github", "repo": "acme-corp/plugins" }
  ],
  "extraKnownMarketplaces": {
    "acme-tools": {
      "source": { "source": "github", "repo": "acme-corp/plugins" }
    }
  }
}
```

Watch the shapes, since they differ. The allowlist is an array of direct source objects. `extraKnownMarketplaces` is keyed by marketplace name, here `acme-tools`, and each named marketplace holds a nested `source` object. Both keys are needed because the allowlist alone doesn't register your marketplace.